**Q: Claude Opus 5 is only our backup route when the primary model fails. If we point that fallback at Claude Fable 5.2, do we have to rebuild the client?**

No rebuild is needed. Claude Fable 5.2 follows the same Messages API and tool use patterns as Claude Opus 5, whether you move your main traffic or only a fallback path. The first edit is the model string, shown here in Python:

```python
model = "claude-opus-5"  # Before
model = "claude-fable-5-2"  # After
```

Treat that as step one rather than the whole job. Some settings that Claude Opus 5 accepts, such as `thinking: {type: "disabled"}` and a forced `tool_choice`, return a 400 error on Claude Fable 5.2, so check the fallback's requests for them too.